Three and a half hours without activity is the point at which Claude Code ends a certain kind of watch on an artifact. Release 2.1.283, dated September 25, 2026, introduced this cutoff, and either republishing the artifact or watching it once more brings the watch back. The kind affected is the automatically armed artifact watch, as opposed to one the user requested.